An alert fires each time a public library's catalogue chatbot boots: "empty reply from model." The developer recently added a startup request that loads the long system prompt ahead of visitors, and the shared error handler treats its result as a failure.

Nothing is broken. That startup request is a Claude API prompt cache pre-warm, a call with `max_tokens: 0` that processes the prompt, writes it to the cache at the `cache_control` marker and generates nothing. Its normal response has three recognisable parts:

- `content: []`, an empty list, because no answer is produced
- `stop_reason: "max_tokens"`
- a populated `usage` block

The handler should accept the empty content and that stop reason for this call. The `usage` block is the part worth logging: zero output tokens are billed, and the ordinary cache-write charge appears under `cache_creation_input_tokens`.